With finals three weeks away and a long torts syllabus still ahead, Hana wants to save time. Her plan is to find out which cases will be tested and write up only those.

She will not get that list from the `/case-brief` skill in the law-student plugin of Anthropic's claude-for-legal repository. Telling students what is on the exam is one of the things the skill says it does not do. Its advice is short: "Brief everything; the exam will surprise you."

So when Hana runs `/law-student:case-brief`, the skill's instructions give Claude no role in picking out which cases she can skip. The skill's job is to help her write a case brief, a tool for remembering what a case does, in her own format. Following its advice, she would brief every case, because she cannot count on the exam matching her guesses.